**Q: Can I leave off the end date when querying organization costs in the Claude API, or ask for a whole quarter in one request?**

You can sometimes omit it, but a quarter is too long. On the beta endpoint `GET /v1/organizations/analytics/cost`, the range may span at most 31 days, so a quarter needs several requests.

The `ending_at` parameter is the exclusive end of the range. It is required when `time_bucket_width` is set. Without time buckets, it defaults to the earlier of now and `starting_at` + 31 days.

One exception tightens these rules: with `claude_project_id` or a tag in `group_by[]`, the maximum range can be lower than 31 days and `ending_at` can be required.